"How do I get back what I missed?" asks a developer of a language-tutoring site. A tutor agent was building a lesson plan when the server's connection to it broke. Her workaround was to ask the agent to repeat itself.

No repeat is needed, because a Claude Managed Agents session (beta) has an event history that the Rust SDK can read. With `events` set to `client.beta().sessions().events()`, the call is:

```rust
events.list(&session.id).auto_pager()
```

The history includes events that the dropped stream never delivered, such as the agent's messages and tool calls from the outage. It differs from `events.stream(&session.id)`, which delivers only events that come after it is opened.

Events that the site processed before the break are in the history as well, so she keeps the IDs she has handled and skips them. If the turn may still be running, she also opens the stream again.